An answer box in a lesson built with Anthropic's `k12-lesson-plan-creation` skill means only that students need room to write, and its appearance is left for Claude to design in the way that serves the page. Content is treated more strictly: all of a document must reach its Claude Doc or its Design pages, with shared wording kept word for word. This split comes from `rendering/claude-artifact.md` in anthropics/k12-teacher-skills, which treats `lesson.json` as the lesson's content and its blocks as statements of what each thing is.